`allowManagedModsOnly` in Claude Code's `sec-default` plugin is read from managed settings alone, through this call:

```
$.settings.read({ source: "policy" })
```

An identical entry in a person's, a project's or a `--settings` file turns it neither on nor off. A host launching Claude Code with `--managed-settings` can switch it on there but cannot switch it off. An administrator's own value under the current id, `cc-plugin-sec-default@builtin`, stands over the host's even when it is `false`. Where an administrator's managed settings apply and do not set `parentSettingsBehavior` to `"merge"`, the host's whole document is left out.